Recipes are the templates in Cardboard, the AI video editor listed as a plugin in the Claude marketplace. Cardboard offers 50+ of them, covering podcast clips, travel montages, launch videos, product showcases and more. After picking a recipe, the user can refine the pacing, order and text of the video until it feels right.